**Can I block old Claude Code versions for my team by committing a version floor to `.claude/settings.json`?**

A project file can't enforce that. The key that makes Claude Code refuse to start on a version older than your organization requires is `requiredMinimumVersion`, and it can be set only in managed settings, meaning the settings your organization deploys. Its counterpart, `requiredMaximumVersion`, makes Claude Code refuse to start on a version newer than your organization allows, and it is managed-only too.

You may be thinking of `minimumVersion`, which does work in any settings file. That key has a different job: it keeps auto-updates from installing anything below a given version. For a refusal at startup, use the two `required` keys through managed settings.